The Unity Lifecycle Workflow in the Zoom plugin's Video SDK skill (anthropics/knowledge-work-plugins) gives a Unity app two jobs once the session is joined. Local media is started and stopped through the APIs of the Unity wrapper, which the app initialized earlier. Updates about participants and media are applied to Unity scene objects. These are steps 4 and 5 of its operational sequence, and they precede the final cleanup of resources.